A closed event stream doesn't prove that a turn is over on self-hosted Claude Managed Agents releases after 0.16.0. If the stream has been quiet for 10 minutes, it closes without reporting an error, even though the agent might still be at work. Update clients so that they connect again and list past events. While those client updates are pending, an operator can increase `limits.event_stream_idle_timeout`.